**I already have a Slack channel set up for Claude Tag. Can I bring it into Terraform state instead of just applying over it?**

Yes. In the Anthropic Terraform provider, which is in public beta, the `anthropic_beta_claude_tag_slack_channel` resource supports import through the `terraform import` command:

```shell
terraform import anthropic_beta_claude_tag_slack_channel.example_beta_claude_tag_slack_channel '<id>'
```

Here `example_beta_claude_tag_slack_channel` is the example resource name and `<id>` is a placeholder, so replace both with your own values. Importing and then running a plan shows what the channel stores. That matters because the first apply over an existing channel clears the stored `enabled`, `instructions`, `model`, `environment_id` and `guest_policy` that your `settings` leaves out, the plan does not list them, and the old values cannot be restored.